**Cloud sandbox versus self-hosted sandbox in Claude Managed Agents: does switching change zero data retention eligibility?**

Switching doesn't make the sessions eligible. Zero data retention (ZDR) is listed as "not eligible" for self-hosted sandboxes, which are in beta. The single exception is self-hosted Managed Agents under Legacy ZDR.

Two similar names are easy to mix up here. A self-hosted sandbox moves only the tool execution into your infrastructure, and Anthropic continues to run the agent. Self-hosted Claude Managed Agents means running the whole Managed Agents service on your own infrastructure, not only the sandboxes.

With a self-hosted sandbox, tool inputs and outputs still travel to Anthropic's side so the model can read the results. Sessions are stateful resources, and their transcripts persist until you delete them.